**claudeHandovers**

`claudeHandovers` is a property of a response entry in the transcript of a `LanguageModelSession` when you use the beta Swift package `ClaudeForFoundationModels` with fallback models. It reports a handover: a model declined after it had started to answer, and the fallback model continued from its text. The response reads as one answer, with an empty text segment marking the handover. A handover has `fromModelID` and `toModelID`:

```swift
for case .response(let entry) in session.transcript {
  if let handover = entry.claudeHandovers.last {
    print("\(handover.fromModelID) declined, and \(handover.toModelID) finished the answer")
  }
}
```